IdP-managed auth is the generally available identity source in Claude's Enterprise-managed auth for Team and Enterprise plans. It requires single sign-on (SSO) with a supported identity provider, and that provider controls who gets access to connectors. Okta is supported, with more identity providers coming soon. The other identity source, Claude-issued auth (beta), doesn't use an identity provider, so it needs no identity provider setup.